A genealogy agent searches parish records through tools. Its developer, running it on Claude Opus 5.6 (`claude-opus-5-6`), sees quick remarks such as "Trying the 1890 register" but never a longer account of what the last search turned up.

Length explains the split. On Claude Opus 5.6, text between tool calls that runs longer than a sentence or two is a progress update, and progress updates belong to `thinking` blocks. Those blocks are empty by default, which hides both the updates and the model's reasoning. Shorter text between tool calls stays in `text` blocks, so the quick remarks still arrive.

To get summaries through the Messages API, the developer sets the `display` field of `thinking`. The value `"summarized"` covers updates and reasoning together. The value `"updates"` is in beta, covers progress updates only, and needs the `thinking-display-updates-2026-08-18` beta header.